A user asks a coding agent to run a package's tests and say what failed, and the run lasts 4 minutes. The first Claude Messages API request carries that task and yields a `run_tests` call. The second goes out immediately with a `status: "running"` result, and Claude announces the run and calls the `wait` tool. The third is sent at completion and adds this message:

```json
{ "role": "user", "content": [
  { "type": "tool_result", "tool_use_id": "toolu_02", "content": "A result arrived." },
  { "type": "tool_result", "tool_use_id": "toolu_01", "content": "227 passed, 1 failed: test_login" }
] }
```

Here `toolu_02` is the `wait` call and `toolu_01` is the `run_tests` call. Claude then names the failed test, completing the typical async tools flow.